**`--allow-account-switch` and `CLAUDE_CODE_DISABLE_ACCOUNT_DIALOG`**

`--allow-account-switch` lets `claude -p` continue a session that belongs to another account. `CLAUDE_CODE_DISABLE_ACCOUNT_DIALOG=1` turns off the question that a terminal session asks before it continues on another account. Both relate to checks that Claude Code 2.1.359 (January 5, 2027) introduced for setups with telemetry or feature flags off. Under that condition, `claude -p` began stopping unless the flag is passed, and terminal sessions began asking first.

```
claude -p --allow-account-switch
CLAUDE_CODE_DISABLE_ACCOUNT_DIALOG=1
```